**Q: My new Windows 11 laptop came with Python from the Microsoft Store. I believe that's good enough for onboarding a Cardputer with m5-onboard, but can you confirm?**

Yes, it works. The m5-onboard skill from the cwc-makers plugin notes that newer Windows 11 machines may have Python pre-installed via the Microsoft Store. That version has quirky PATH behavior and lives under `%LOCALAPPDATA%\Packages\PythonSoftwareFoundation.Python.*\`. The skill's `detect.py` script, which discovers the port and identifies the chip, checks that location too.

If you have a choice between installs, the skill considers the winget version of Python more predictable:

```
winget install Python.Python.3.13
```